Estimating costs for Claude Models on Google Cloud (Google managed) takes two inputs: the prices on the Generative AI pricing page, and the endpoint type that you use, whether global, multi-region, or regional. The company that publishes that page also issues your invoice, manages your rate limits and quotas, documents how to ask for a larger quota, and governs how data is handled. In every one of these areas, the responsible party is Google Cloud.